To see which instrument vendors the allotropy library can parse natively, print the name of each member of its vendor enum:

```python
from allotropy.parser_factory import Vendor

for v in Vendor:
    print(f"{v.name}")
```

TapeStation XML corresponds to `AGILENT_TAPESTATION_ANALYSIS`. Other common entries are `APPBIO_QUANTSTUDIO`, `MOLDEV_SOFTMAX_PRO`, `THERMO_FISHER_NANODROP_EIGHT` and `BECKMAN_VI_CELL_BLU`, out of a much longer list. This direct check of `Vendor` appears under Tier 1, native allotropy parsing, in the instrument-data-to-allotrope skill from the bio-research plugin in Anthropic's knowledge-work-plugins repository.